Every routine message from Kofi's Model Context Protocol (MCP) server carries the same `info` label, whether it traces a function call or reports a changed setting. The server handles class schedules for a school, and its output cannot be filtered usefully.

MCP Logging, which lets servers send structured log messages to clients, gives the four lower severity levels distinct meanings:

- `debug`: detailed debugging information, such as function entry and exit points.
- `info`: general informational messages, such as operation progress updates.
- `notice`: normal but significant events, such as configuration changes.
- `warning`: warning conditions, such as use of a deprecated feature.

Kofi's function traces belong at `debug`, and the changed setting belongs at `notice`. Relabelling helps for now, but Logging is deprecated as of protocol version `2026-07-28`, and existing implementations SHOULD migrate to `stderr` for stdio transports or to OpenTelemetry.